**Armanino and Claude: an accounting firm adopts AI**

Armanino is one of the largest accounting firms in the United States, and it helps organizations with complex audit, tax and consulting problems. Anthropic's Claude Platform customer case study describes the firm using Claude on Amazon Bedrock across all three practices. By building AI into its workflows, the firm is cutting manual tasks, improving communication with clients and speeding up innovation.

Accounting and consulting services have traditionally been highly manual, and clients have often had limited visibility into the process. The initiative to change this at Armanino was led by AJ Yawn, Partner in Charge for Product and Innovation. He stated the ambition this way: "We want to lead the industry on adopting AI for critical accounting workflows." The software engineers on his team were building a platform meant to put AI capabilities within reach of everyone at the firm, auditors and consultants alike.

Existing infrastructure shaped how the firm deployed Claude. Armanino had already built its modern serverless architecture on AWS, so Amazon Bedrock was a natural fit for deploying AI applications, and the firm chose to run Claude there.

Three headline figures open the case study, presented as estimated time savings in audits:

- Time spent on manual writing tasks falls by 65%.
- Follow-up clarifications needed decrease by 60%.
- New AI-powered tools go from idea to production in 2 weeks.

According to the case study, the improvements have let Armanino deliver faster and spend more time on high-value items that benefit its clients.